**The composite action pattern in the Claude Code base action**

The composite action pattern is one of the key design patterns of the Claude Code base action, the GitHub Action in the `base-action` directory of anthropics/claude-code-action that runs Claude Code within GitHub workflows. The action follows this pattern to orchestrate multiple steps. Those composite action steps are defined in the action definition file, `action.yml`, together with the action's inputs and outputs.